**Reaching command history and agent view from vim NORMAL mode in Claude Code**

You can step through command history without leaving NORMAL mode in Claude Code's vim-style editing. Once the cursor has hit the start or end of the input and has nowhere further to go, the vertical movement keys, `j` and `k` or `↑` and `↓`, browse history. Agent view is reachable too: with nothing in the prompt, in either NORMAL or INSERT mode, the key that opens it is `←`.